**When plugin use doesn't show up as Claude Science spend**

If an organization has restrictions such as HIPAA or customer-managed encryption keys, its members' use of tools and skills from the Claude Science plugin isn't recorded as Claude Science spend. An administrator in such an organization who is looking for the cost of that activity should look under a different heading, since it is attributed to Chat or Cowork spend.